Mismatches between a fund's capital-account statements and its net asset value (NAV) pack can be flagged before distribution. Anthropic's guide "The AI investment firm" assigns that job to Claude, which ties each statement back to the NAV pack and marks those that do not agree. The step belongs to the guide's fund finance use case called "Checking the administrator's NAV".